**`onCloudRecordingStatus` in the Zoom Video SDK for Windows**

`onCloudRecordingStatus` is the delegate callback through which the Zoom Video SDK for Windows delivers changes in cloud recording status. It has two parameters: a `RecordingStatus` value and an `IZoomVideoSDKRecordingConsentHandler*` for handling consent. In the cloud recording example of the Zoom plugin (anthropics/knowledge-work-plugins), the override does no work of its own and passes both arguments to `RecordingManager::OnRecordingStatus`, a method of the example's wrapper class.

```cpp
void onCloudRecordingStatus(RecordingStatus status,
                            IZoomVideoSDKRecordingConsentHandler* handler) override {
    m_recordingManager->OnRecordingStatus(status, handler);
}
```